**Where to begin when learning to prompt one Claude model**

*I've been handed a Claude Opus 5.6 project plus a folder of prompts from an older generation. What do I read, and when?*

Start with the prompting page for your model, here Prompting Claude Opus 5.6. Model-specific guidance tells you where a single model behaves differently and what to change in your prompt. After that, read the general techniques in Anthropic's prompting best practices guide: general principles, output and formatting, tool use, thinking, agentic systems and capability-specific tips.

Your inherited folder is handled separately. The guide's migration considerations explain what to change in prompts written for earlier generations. API changes between models are covered in the Migration guides, and capability comparisons are in the Models overview.